**How to report a security vulnerability in Claude Code**

Claude Code is Anthropic's agentic coding tool. It lives in the terminal, understands a codebase, and executes routine tasks, explains complex code and handles git workflows through natural language commands. Its public GitHub repository, `anthropics/claude-code`, contains a file named `SECURITY.md`, and that file tells security researchers where a vulnerability report should go.

1. **Validate the finding.** The request in `SECURITY.md` concerns "any validated vulnerability," so the reporting route it describes is meant for a problem that has been confirmed.

2. **Send the report through HackerOne.** Anthropic manages its security program on HackerOne, and the policy asks that a validated vulnerability in Claude Code be filed with HackerOne's submission form at this address:

   ```
   https://hackerone.com/4f1f16ba-10d3-4d09-9ecc-c721aad90f24/embedded_submissions/new
   ```

3. **Look up the bounty rules on the program page.** `SECURITY.md` has a short part headed "Anthropic Bug Bounty." It does not set out the rules itself. It says that the Bug Bounty Program Guidelines are defined on Anthropic's HackerOne program page:

   ```
   https://hackerone.com/anthropic
   ```

The policy also says how Anthropic regards these reports. In Anthropic's words, "The security of our systems and user data is Anthropic's top priority." The company adds that it appreciates the work of security researchers who act in good faith when they identify and report potential vulnerabilities. The file opens by thanking readers for helping to keep Claude Code secure.